Organizations whose Claude Desktop settings arrive from a configuration server or the Admin Console can lose certain keys by placing them in a device profile, because those keys are discarded as soon as the served settings take effect. Serving them is also tolerated by outdated installs, which ignore an unrecognized key in served settings or a local configuration file and still honor everything else. The notes for version 6.28899.2 (2026-11-19) gave this instruction for its two new keys: `autoModeRules`, for Auto mode rules, and the Beta `sshHostSandboxUnavailable`.